Reviewing a drafted email without retracing the full thread is possible for Anthropic Japan sales rep Shahboz Ibragimov because each draft opens with a short summary of what is going on. His routine is to read it, confirm, revise and send. Matters like pricing questions, sensitive accounts or ambiguous requests come to him, according to a written rulebook that sets each agent's lane. The summarized drafts come from Henji, Sabaki and Nokori, three agents in his fleet known as the Nakama.